**A turn that ended because of a null byte in a path**

On Claude Code versions earlier than v2.1.281, a single null byte in a file path was enough to stop an entire turn. The affected tools were NotebookEdit, Edit, Write and Read, and the tool in question was never executed. Later versions return the failure to Claude as the tool's result so that it can retry within the same turn. The older, turn-ending failure is identified by an error naming `Path contains null bytes`.